# Anatomy of a checkpoint in the Access Transparency log

A checkpoint is the signed summary at the center of Anthropic's Access Transparency transparency log (beta, read through the Compliance API). It is a short piece of text, and a fresh one is published every time an organization's log gains entries. It has four parts.

**Origin.** This string names the log. It takes the form `axt.anthropic.com/<your organization UUID>` and never changes during the organization's life. A verifier builds the expected value from the UUID shown in the Claude Console, not from an API response:

```python
def expected_origin(organization_uuid: str) -> str:
    return f"axt.anthropic.com/{organization_uuid}"
```

**Size.** The checkpoint states how large the log currently is.

**Root hash.** The log is a Merkle tree whose leaves are events, and this one hash commits to all of them.

**Signature.** One or more of the log's signing keys sign each checkpoint. The matching public keys come from the verifier keys endpoint, in-band. When the signing key also appears among Anthropic's published key fingerprints, the signature proves that Anthropic's log issued the checkpoint.

## Why a checkpoint is worth keeping

Whoever stores a checkpoint can come back later and require proof that the current log still contains all the entries it covered, with the same content and in the same sequence.

That value lasts through a planned key rotation. Anthropic lists the replacement key at the verifier keys endpoint before using it to sign anything, and it leaves the previous keys listed. A checkpoint signed under an earlier key can therefore still be verified after a newer key has started signing.